**Selecting the `flex` or `priority` Bedrock tier**

Claude Desktop on 3P, the third-party inference configuration of Claude Desktop, can request a Bedrock service tier of `flex` or `priority` by sending the `X-Amzn-Bedrock-Service-Tier` header. On-demand needs no value at all, so the setting stays empty in that case. The enum key that controls the header, supported from version 1.5186.0, is `inferenceBedrockServiceTier`. Deployments on the Bedrock Mantle provider get no effect from it, since Mantle ignores this key.